`zoomapps-texteditor-vuejs`, `zoomapps-customlayout-js` and `zoomapps-cameramode-vuejs` are official Zoom Apps SDK samples, each tied to particular app modes. The partner-built Zoom plugin in Anthropic's `knowledge-work-plugins` repository describes the first as a Collaborate Mode text editor, the second as covering Immersive Mode and the Layers API, and the third as Camera Mode plus Immersive Mode. A fourth repository in the same Zoom Apps SDK table, `zoomapps-serverless-vuejs`, shows a serverless Zoom App on Firebase.